`checkinVisitor` is the operation ID of the Zoom Rooms API call that checks in a visitor. It is one of the 6 operations under the Visitor Management tag in `rooms.md`, the endpoint inventory of the partner-built Zoom plugin in anthropics/knowledge-work-plugins. The request is a POST, and the path carries the ID of the visitor's invitation:

```
POST /visitor/invitation/{invitationId}/checkin
```